A developer who needs a Fable model on Amazon Bedrock, and wants thinking blocks to hold in turns that follow an API-written compaction summary, has a single candidate. The same model also works for this Messages API beta on Claude Platform on AWS, Anthropic-hosted Microsoft Foundry, Claude Models on Google Cloud (Google managed), and the Claude API, though Azure-hosted Microsoft Foundry leaves it out. For compaction and preserved thinking, the model with that reach is Claude Fable 5.1.